An operations consultant has a basic agent working but keeps hitting the same gaps: it forgets standing instructions, writes the same way for every reader, and she'd like it to lay out a plan before doing anything.

The Chief of Staff Agent, recipe 01 of the Claude Agent SDK cookbook in Anthropic's claude-cookbooks repository, explores features for each gap. CLAUDE.md files hold persistent instructions for memory and context. Output styles tailor communication to different audiences. Plan mode provides strategic planning without execution for complex tasks. The recipe also covers custom slash commands as shortcuts for common operations, hooks for automated compliance tracking and audit trails, and subagent orchestration, which coordinates specialized agents for domain expertise. Finally, it uses the Bash tool to run Python scripts for procedural knowledge and complex computations. The companion code is in `chief_of_staff_agent/`.